Months of configuration and reliance on outside partners were once needed for certain technology problems, one firm said in Anthropic's Claude for Financial Advisors announcement, but its in-house development team could increasingly solve them. The condition was having Claude and the meeting assistant Zocks integrated directly into the firm's stack. The firm said this let it move faster and make technology adapt to advisors, and it credited the fundamental change in how advisor technology is built to MCPs.